**Organization or bare workspace in Asana**

Asana's REST API lets a caller check whether a workspace is an organization or only a bare workspace. According to the asana-api skill in Anthropic's claude-tag-plugins repository, the caller can see both kinds that it belongs to with `GET /workspaces`, and can read the members of any one of them with `GET /workspaces/{workspace_gid}/users`. The distinction itself appears when one workspace is fetched:

```
GET /workspaces/{workspace_gid}
```

The field in that record that separates the two kinds is `is_organization`.